**Q: Could someone paste a curl command I can run to see our organization's Claude Tag Bundles? I just want a quick look from the terminal before writing any code.**

Put your API key in the `ANTHROPIC_API_KEY` environment variable and call the Claude API's beta List Bundles endpoint:

```bash
curl https://api.anthropic.com/v1/organizations/claude_tag/bundles \
    -H 'anthropic-version: 2026-10-21' \
    -H 'anthropic-beta: experimental-claude-tag-2026-10-21' \
    -H "Authorization: Bearer $ANTHROPIC_API_KEY"
```

The key travels as a Bearer token in the `Authorization` header. That header uses double quotes so the shell expands the variable. With no query parameters, the command returns the first page of up to 20 Bundles, newest first. Bundles that Claude Tag manages for itself are left out of the output.